**`messages.create` with `output_config`: the basic Ruby pattern**

`anthropic.messages.create`, called with `output_config: {format: Output}`, is the basic way to request structured output in the Anthropic Ruby SDK. `Output` is an `Anthropic::BaseModel` subclass describing the JSON shape Claude should follow, and `anthropic` is an `Anthropic::Client`. Once the call returns, `message.parsed_output` gives back an instance of the `Output` class, or `nil` when no parsed instance is available.

```ruby
class Output < Anthropic::BaseModel
  required :numbers, Anthropic::ArrayOf[FamousNumber], min_length: 3, max_length: 5
end
# FamousNumber is another BaseModel class, with `required :value, Float`

message = anthropic.messages.create(
  model: "claude-sonnet-5-6",
  max_tokens: 1024,
  messages: [{role: "user", content: "give me some famous numbers"}],
  output_config: {format: Output}
)

message.parsed_output
```